When an application built on the Claude API needs Claude to attribute information to its source, the feature that fits is citations. It has been part of the API since January 23, 2025, a release date that it shares with Messages API support for custom content documents and for plain text documents.